Not every Claude model accepts a tool call answered with `status: "running"`, since async tools are limited to select models. A tool loop on the Claude API doesn't have to hard-code the list of supported names. It can check in code before any Messages API request goes out: retrieve the model from the Models API and read the value at `capabilities.async_tools.supported`.